Letting a Zoom webinar user raise or lower a hand takes one call on either platform. On iOS the calls go through a webinar controller:

```swift
let webinarController = meetingService.getWebinarController()
webinarController?.raiseHand()
webinarController?.lowerHand()
```

A web app calls `client.raiseHand()` or `client.lowerHand()` directly on the client. To learn whether its own user's hand is up, it reads `client.getCurrentUser().bRaiseHand`, and to follow changes it watches `user-updated` payloads for a defined `bRaiseHand` field. These patterns come from the Meeting SDK webinars reference in the Zoom plugin for Claude.